# True or false: five claims about Linked billing

These statements test common assumptions about Linked billing, the beta Claude Platform OAuth feature through which an app's Claude API requests are charged to a customer's linked Claude organization.

**"A startup can spend its program credits through my app."**
False. Credits from Anthropic's partner, VC, and startup programs aren't eligible. Some promotional credits are also excluded, including the monthly API credits included with Claude Max, Ultra, and Team plans.

**"A 402 tells me the customer ran out of credit."**
False. The Claude API can return a 402 when nothing on the billed account can pay, but the response doesn't distinguish a lack of credit from a spend limit. The error to look up is `linked_organization_spend_limit_reached`.

**"My workspace spend limit protects customers from a large bill."**
False. Spend limits that you set for your organization and workspaces don't apply to customer-billed requests. The controls that apply are the customer's spend cap for your app and the monthly spend limit of their organization.

**"My organization's spending can block requests that a customer pays for."**
True. When your organization hits its usage tier's monthly spend cap, all of its requests are refused with `enforced_spend_limit_reached`, whoever pays. Usage billed to customers doesn't add to the total measured against that cap.

**"If an organization finishes linking, it's eligible."**
False. An organization that has only a Claude subscription can't link, so it never gets that far. One billed through a cloud marketplace (AWS, Google Cloud, or Azure) may be refused at linking, or may link and then be refused on every request billed to it.